**Moving a dependency file from the 0.x to the 1.x Claude Python SDK**

To get a project onto the 1.x line of Anthropic's Python SDK, two things change: the declared requirement and the lockfile. Projects that pin exactly use `==` with the latest 1.x version number. Those that prefer compatible releases write `anthropic~=1.0`, or `^1.0` under Poetry. Where ranges are the convention, the line becomes:

```
anthropic>=1,<2
```

The lockfile then has to be rebuilt so that it matches, using whichever of `pipenv lock`, `pip-compile`, `poetry lock` or `uv lock` belongs to the project's tooling.